The testdino-manual-tests skill, which the TestDino plugin provides for manual QA test cases and suites, addresses the format of data sent to the TestDino MCP server. It tells Claude to send structured arrays for fields like tags when the MCP payload requires arrays. The instruction is conditional on that requirement, and tags are named as an example of such a field.